**Q: Our repo is huge, and starting a session in Claude Desktop's Code tab sits on checkout forever. Can I cancel that? Side question: how do I hand terminal output to Claude?**

Claude Desktop v1.17377.1 (2026-06-30) addressed both in the Code tab. While a session's worktree was being set up, the app showed step-by-step progress and a Stop button, so a long checkout on a large repository could be cancelled. For the terminal question, the release added a right-click menu in the Terminal pane with three items: Copy, Paste, and Attach selection as context. Select the output you care about, right-click, and choose Attach selection as context.